A pub-quiz app generates hundreds of trivia questions each night, and its developer wants shorter, cheaper responses from Claude Opus 5.6. The effort parameter fits, because it controls how many tokens Claude spends on a response, and lower levels trade some capability for speed and cost. In the Python SDK on the Claude API:

```python
client = anthropic.Anthropic()

response = client.messages.create(
    model="claude-opus-5-6",
    max_tokens=4096,
    messages=[{"role": "user", "content": "Write five trivia questions about rivers"}],
    output_config={"effort": "low"},
)
```

While describing the change to teammates, the developer writes that the parameter is "always eligible for zero data retention." That wording overstates it. Requests to `/v1/messages` that use `effort` are eligible for zero data retention, but restrictions apply to Covered Models, so the model in use has to be checked against that category. The same usage is also HIPAA eligible.